Inside a `condition`, a Claude Platform Workload Identity Federation rule evaluates Common Expression Language (CEL), and the result must be `true` for the JWT to pass. The expression sees a single variable, `claims`, which is a map of the full decoded claim set with nested objects exposed as nested maps.

```text
claims.sub.startsWith("repo:acme-corp/") && claims.ref in ["refs/heads/main", "refs/heads/release"]
```

Treat it as a security boundary: matching more inputs than intended grants more access than intended. Prefer the static matchers `subject_prefix`, `audience` and `claims` where they can state the constraint.